When a body of coding work is long and involves parallel sessions, Claude can take over coordinating those sessions so that you don't have to. This is available in Claude Code on the web, the browser version at claude.ai/code, which also runs in the Claude app for iOS and Android. The way to get that coordination is to create a project.